A student teacher rehearsing a second-grade lesson notices that the opening discussion question appears in her plan but nowhere on the children's page. She also sees that her script never spells out the story problem.

Both choices follow the output contract of Anthropic's `k12-lesson-plan-creation` skill. A student page shows only the student-facing wording of a task. An oral or teacher-led task, like her discussion question, prints nothing there.

In the lesson plan, the teacher's script sits beside the exact prompt students will see. The script points to that prompt rather than quoting it again, with a line such as "read the story in the box aloud." She reads the story from the prompt next to her script, and because shared content is worded once and reused identically, it matches what the children have on their page.